**A short introduction for new Claude for Excel users**

A person who is new to Claude for Excel, Anthropic's product that brings Claude to Excel workbooks, and who wants a quick first look can get one in 7 minutes of viewing. Claude Academy hosts that introduction among its tutorials. To find it, look for the title "Getting started with Claude in Excel", which uses the product's other name, Claude in Excel.